**The pair of byte limits under `limits`**

`limits.max_model_request_bytes` and `limits.max_event_read_bytes` bound how big a session can get on a self-hosted Claude Managed Agents server. The first caps the messages in one model call, and the second caps how much of one thread's events the server loads into memory. Either limit can end a very long or very large session, and that ending is permanent. An operator who moves either setting away from its default should choose a value of at least 1 MiB.